One shared constant, `IDLE = "session.status_idle"`, serves two parts of a tailoring shop's measurement assistant: a live view of the agent and an HTTP endpoint that receives notifications. The live view updates correctly, while the endpoint's comparison never matches. Claude Managed Agents (beta) keeps webhook event types separate from the event types on a session's stream, and some names differ. The stream emits `session.status_idle` when the agent has stopped and is waiting for input, and webhooks use `session.status_idled`. The developer splits the constant in the Python code:

```python
STREAM_IDLE = "session.status_idle"
WEBHOOK_IDLE = "session.status_idled"
```

Any other name copied from stream-handling code into the webhook handler needs checking against the webhook event types, since a stream name can't be assumed to carry over.